An HR business partner has been asked to line up analytics help for half a year and is unsure what kind of working relationship the plan amounts to. In the employment-legal plugin from Anthropic's claude-for-legal GitHub repository, the worker-classification skill is meant for requests like hers, including "we want to bring on a contractor", "is this a vendor or a temp" and "how should we classify this person".

She invokes it with a slash command and can add a description of the proposed arrangement:

```
/employment-legal:worker-classification
We want to bring on a data scientist for 6 months, working out of our
SF office, using our tools, embedded in our analytics team.
```

The description is optional. If she has not gathered her thoughts yet, she can type `/employment-legal:worker-classification` alone, and the skill will ask her for the details.